**List External Keys and Get External Key (Anthropic beta Organization API)**

List External Keys and Get External Key are the two read endpoints for external key configs in Anthropic's beta Organization API. The first lists the configs in the caller's organization, and the second retrieves one of them by its ID:

```
GET /v1/organizations/external_keys
GET /v1/organizations/external_keys/{external_key_id}
```

Both work within the caller's own organization.